**Third-party platform connections and Claude for Government: which event deletes Outlook data**

On a third-party platform connection, where Claude for M365 uses an organization's own Vertex AI, Bedrock, Azure, or gateway endpoint, signing out is the only sign-in event that deletes Claude for Outlook data. An exception applies when the organization manages the add-in from the Enterprise Admin Console: for its members, both signing out and an account switch apply. In Claude for Government, only signing out deletes this data.